# A conversation about leaving `publicInternet` mode on AKS

Two engineers run self-hosted Claude Managed Agents on Azure Kubernetes Service (AKS) and want to move the sandboxes to the `gateway` egress mode.

**Ines:** Our pool has Pod Sandboxing, the label `cma.anthropic.com/sandbox-node=true` and the taint `cma.anthropic.com/sandbox-node=true:NoSchedule`. Is changing `egress.mode` enough?

**Tomas:** It depends on `aks.networkPolicy`, which names our policy engine. With `calico` or `azure` we have to keep `egress.mode: publicInternet`. Both `gateway` and `closed` need `cilium`, plus extra setup from the release archive's documentation.

**Ines:** We're on `cilium`. What else?

**Tomas:** LocalDNS, the DNS proxy on each node. AKS might have switched it on by itself, and in those two modes a sandbox that can reach it doesn't start. Save Microsoft's LocalDNS configuration template as `localdns.json`, set the top-level `mode` to `Disabled`, and update the pool if it's on:

```bash
az aks nodepool update --resource-group my-group --cluster-name my-cluster --name mypool \
  --localdns-config ./localdns.json
```

That reimages the nodes, so running commands stop, though `/workspace` files stay. The pools that can run the egress gateway need it too. New pools take the same flag on `az aks nodepool add`.

**Ines:** Once we're in `gateway` mode, how do we know a later upgrade won't leave sandboxes unable to start?

**Tomas:** Before upgrading, we run the startup checks ourselves from a running sandbox pod where no session has run a command, for every address and port the mode tests. One of the LocalDNS addresses, for example:

```bash
kubectl -n cma exec <pod-name> -c worker -- nc -z -w 3 169.254.10.10 53 && echo reachable
```

`reachable` predicts a failed check. A bare exit code means blocked, and a pod or `nc` error means nothing was tested. On AKS we also test the chart before agents do real work.